Confirming that the Sentry triage quickstart for Claude Managed Agents works takes three checks, as laid out for Claude in the quickstart's CLAUDE.md. Claude looks over the triage report that was downloaded. It reads whatever `session.error` the run produced, if there was one. From the setup output, it reads the line about the Sentry credential, which is labeled `credential: validation status`.